**Drawing a rounded frame in a Claude Code mod's pane**

A rounded frame around text in a Claude Code mod comes from a `Box` element with `borderStyle: 'round'`. The frame does not shrink to the text when its `Box` sits in a column `Box`: it runs the whole width of the pane, the area a mod opens as a sidebar in a wide fullscreen terminal or as a framed region above the prompt in other cases. The JavaScript below shows that arrangement:

```javascript
Box({
  flexDirection: 'column',
  children: [
    Box({
      borderStyle: 'round',
      paddingX: 1,
      children: [Text({ children: ['text'] })],
    }),
  ],
})
```